**Testing for a transient error or a rewritten error body**

An unfamiliar `400` or `422` body from an LLM gateway leaves Claude Code with two possibilities worth testing when the request replayed `thinking` or `redacted_thinking` blocks from previous turns. The failure may be transient, so the client can resend the identical body. The gateway may instead have reworded the upstream's rejection of a thinking signature, so a second unrecognized `400` or `422` prompts one more attempt with those blocks stripped. Together these form Claude Code's "retry unchanged, then without earlier thinking" sequence.